**Three checks for a missing or invalid Zoom token**

Is the `Authorization: Bearer ACCESS_TOKEN` header on the request? Is the token in JWT format? Does the token belong to the correct account? The Zoom plugin's `common-errors.md`, in Anthropic's knowledge-work-plugins repository, recommends these three checks when a Zoom REST API call fails because its token is missing or invalid. The failure shows up as HTTP 401 with the message "Invalid credentials." and, in the JSON error body, Zoom error code `200`.